**Q: I'm registering a Google Cloud bucket for Enterprise Frontier Safeguards with the Admin API. I always identify projects by ID, like `acme-claude-storage`. Can I put that in `project_number`?**

Anthropic refuses a project ID in that field. When you register an External Storage (Anthropic's record of your bucket) for customer-owned storage in Enterprise Frontier Safeguards, which is in beta, `provider_config.project_number` takes the Google Cloud project's number. Send it as a string, and set `provider_config.type` to `gcp`:

```json
"provider_config": {
  "type": "gcp",
  "project_number": "123456789012",
  "bucket_name": "acme-claude-retention",
  "region": "us-east5"
}
```

The project ID has its place later in the setup: you enter it in the Claude Console when downloading the Terraform file, and it's the `project_id` variable in `terraform apply`.